The `oncall-handoff` report template, from the claude-tag-oncall plugin in anthropics/claude-tag-plugins, includes a writing rule about grammar: "The system and the customer are the subjects of sentences; the oncall engineer is not." A handoff report written to it describes what a service did or what customers experienced, and it does not build its sentences around the engineer who was on call.